**Installation settings decide access, not the served version**

Installation settings in the Plugins API (Claude Enterprise organizations only) control who can use an organization-owned plugin. They are separate from the served version, which only picks the build. A plugin created through the API begins by inheriting the default of its marketplace, and that default is `not_available` unless someone has set one. Serving a version leaves availability unchanged, so a newly created plugin can have a served build that reaches no member.